**Q: People mention an "analyzer" when tuning Claude apps against evals. Is that a separate product I have to install?**

It is a subagent, spawned with the Task tool in Claude Code. In hill-climbing, the loop of changing a Claude-powered app and re-running a fixed eval, the analyzer is the role that reads train-split transcripts and proposes the next change. A round that needs analysis spawns exactly one, and it is always a fresh one, never carried over from the round before. The reason is context hygiene: transcript content stays inside a short-lived subagent and does not accumulate in the context of the outer session that runs the loop. Rounds whose next change is already clear skip the analyzer altogether.